**Q: I'm new to this and saw "US-only inference" in a list of Claude features. What does it do, and which plan has it?**

US-only inference is a security feature of the Claude Enterprise plan. It keeps your organization's inference within the United States. Inference means the model running to process a request and produce a response, so the feature concerns where that processing takes place. Enterprise includes everything in the Team plan plus additional security and compliance features, and US-only inference is one of those additions, alongside audit logs, SCIM, custom data retention controls, and customer-managed encryption keys.